**Q: I'm curious how a big company like Rakuten puts a newly released Claude model through its paces. Do they have a method?**

Yusuke Kaji, General Manager of AI for Business at Rakuten, described his approach in a July 2026 Anthropic article. He likened testing a new model to embarking on a "new quest," and he said: "The way a good leader prepares stretch goals for their people, we prepare stretch tasks for a new Claude." Kaji had by then seen nearly a dozen Claude model launches. Over that period, the work he could hand to an agent kept growing, from using Claude Code to ship production software to building custom Claude Managed Agents for teams across Rakuten.